**How many plugin IDs can I send when adding plugins to a Claude Tag Bundle?**

Up to 200 distinct IDs. The Claude Tag API, a beta open only to Claude Enterprise organizations, applies this cap to `plugin_ids` on any request that adds a plugin to a Bundle. Go above it and the response has status `400`, the code `plugin_limit_exceeded` in `error.details.error_code`, and this message:

```text
plugin_ids: must hold at most 200 distinct entries when it adds one
```

The count covers the distinct IDs held in the request, so adding even one plugin fails if the list has 201 of them. Trim `plugin_ids` to 200 or fewer and send it again.